**Q: What actually breaks if we skip `parentSettingsBehavior: "merge"` on our Claude Desktop machines? I disabled user-added marketplaces and some plugins still load.**

That symptom matches one of the effects. Without the opt-in, Claude Code can ignore parent settings, which are the settings Claude Desktop passes when it starts Claude Code, when an admin source supplies the machine's managed settings. If it ignores them, the effects include these two. Plugins already installed from user-added marketplaces can keep loading after you turn those marketplaces off in Claude Desktop's managed configuration. A Code tab session under a Claude apps gateway `cli` policy also loses the gateway's egress allowlist.